**How to scaffold a demo commerce agent with the prototype lane**

`/scaffold-commerce-agent`, a command in the commerce-builder Claude Code plugin (GitHub repository anthropics/commerce-agents), has a shorter path for demos called the prototype lane. Use the command for a new shopping or merchant agent; take an existing one to `/review-commerce-agent`.

1. Install the plugin:

```bash
claude plugin marketplace add anthropics/commerce-agents     # or the path of a local clone
claude plugin install commerce-builder@claude-commerce-agents
```

2. Run `/scaffold-commerce-agent` and say "prototype" or "demo". Either word selects the lane.

3. Let Claude find the reference code. The command directs it to the current repo if `shopping-agent/core/shopping_agent/backend.py` is present, and otherwise to a local clone or a clone of `https://github.com/anthropics/commerce-agents.git` under `/tmp`, noting the tag or commit. The lane's reading list is short: the role's `backend.py`, `types.py`, `config.py`, and mock, together with `docs/backends.md` and `examples/retail/api/agent_config.py`.

4. Answer question 1, the role: shopping agent, merchant agent, or both.

5. Answer question 2, the language. A Python project imports the packages, and a project in any other language ports them.

6. Answer question 10, the domain: what you sell or operate, and the nearest directory under `examples/`. The answer sets `domain_search_notes` and `domain_rules`. The question also covers the catalog's shape, whose default is no options, one price per item, and every figure available.

7. Say where the data is. A CSV or JSON export is an acceptable answer.

The remaining questions take their defaults, with the console serving as the shell. Claude plays the plan back before it scaffolds.